**Q: I'm building an eval for a RAG system and saw that the Claude Cookbook uses a model to grade answers. What does the grader actually send back?**

In the end-to-end evaluation of the Claude Cookbook guide "Retrieval augmented generation" (published July 2, 2024), a judge model compares each Generated Answer from the retrieval augmented generation (RAG) pipeline with a reference Correct Answer. Its verdict comes back as XML holding an explanation and a true-or-false flag:

```xml
<content>
<explanation>...</explanation>
<is_correct>true</is_correct>
</content>
```

A wrong answer gets `false` inside `is_correct`. In the recorded run, Claude 3 Haiku generated the answers and Claude 3.5 Sonnet acted as the judge, so expect different absolute scores when you re-run the evaluation on current models.